Reports that mix Claude Code telemetry with Linear project data depend on Claude being connected to Linear. Because MCP support is built into Claude Code, that connection is made by adding an MCP server from the command line. In Kashyap Coimbatore Murali's Claude Code ROI guide, the server points at `https://mcp.linear.app/sse`, and the full command for the Linear MCP server reads:

```bash
# Add Linear MCP server to Claude Code
claude mcp add linear -s user -- npx -y mcp-remote https://mcp.linear.app/sse
```